**Order of steps for moving a live install to `closed`**

*We have people mid-session on self-hosted Claude Managed Agents (Kubernetes), and I want to cut sandbox internet access tonight. What sequence should I follow?*

Be aware first that switching an existing install to `egress.mode: closed` permanently deletes every session's `/workspace` files, and finished sessions are not spared. After putting the `closed` values in `cma-values.yaml`, work in this order:

1. Let the running sessions finish.
2. Copy out the files that you need.
3. Remove the sandboxes of earlier sessions.
4. Apply the values:

```bash
helm upgrade cma kubernetes/chart --namespace cma -f cma-values.yaml --wait
```

None of that cleanup applies to a first install. There you install the sandbox chart in the normal way, using the file with the `closed` values.